Some pull requests have no need for a review: one may be closed, still in draft, automated, or already reviewed. A pull request in any of these four categories is passed over automatically by Code Review, the plugin in the claude.com marketplace that automates pull request review with multiple specialized agents. Its listing describes this behavior as filtering out pull requests that don't need review.